**Ran `/model` halfway through a Claude Code session and the next reply crawled. Nothing else changed. Why?**

Prompt caches are kept per model. The content your previous model had cached isn't available to the one you switched to, so the whole request is recomputed even though its text is identical. That gives you one slow, more expensive uncached turn in which the full conversation history is read without cache hits. Afterward the new prefix, meaning the already-processed start of the request, is cached for the new model. Choosing your model when the Claude Code session begins avoids this cost.